**When plain `http` works for an npm-sourced Claude Code plugin**

Plain `http` is accepted for an npm-sourced plugin only when it points at the default npm registry of the user who is installing. An `http` tarball link to anywhere else is refused, and a different `http` registry causes the install to fail without npm ever contacting it. A Claude Code marketplace maintainer should otherwise write `https` URLs in the `package` and `registry` fields of the `npm` plugin source in `marketplace.json`.